**An ongoing conversation fails though your code didn't change**

Imagine an MCP server that gains a tool while a Claude Opus 5.6 conversation is still open. The next request returns earlier thinking blocks, and the API verifies that nothing before them differs. The altered tool list can break that verification, and the default result is the 400 error "bound to a different conversation". Deliberate edits carry the same risk: when a Claude Opus 5.6 migration step modifies tools or the system prompt, roll it out to conversations that are just starting.